**How long to pause?** A colleague's notes for rolling back self-hosted Claude Managed Agents on Docker Compose say "wait a bit" before stopping the new stack. What for, and how long is a bit?

**Answer:** The pause lets idle sandboxes save their memory store files before you stop them. Its length comes from your configuration: wait 1 minute longer than `CMA_SANDBOX_MAX_IDLE` in the new release's `.env`. With the default setting, the total wait is 2 minutes. If your team changed `CMA_SANDBOX_MAX_IDLE`, add a minute to your own value. Once the time has passed, stop the sandboxes and then the rest of the stack from the new Compose directory.